One lowercase word covers both installing and loading Anthropic's SDK for Ruby. A developer who wants to reach the Claude API types it in the shell after `gem install`, then again in quotes after `require` at the top of the script. The word is `anthropic`, the gem's name. Once it is loaded, the program builds its client from the class `Anthropic::Client`:

```bash
gem install anthropic
```

```ruby
require "anthropic"
client = Anthropic::Client.new
```